# Troubleshooting image and thinking blocks in the Claude Messages API

These entries apply to requests sent to `POST /v1/messages`.

**Symptom: a 400 error reports an image's dimensions and the largest dimensions that fit.**
The image block has `"transformations": {"oversized_image": "error"}`, and the image exceeds the model's maximum image size. The setting is working as intended, since it exists so that an image is never silently scaled down. Resize the image to fit within the dimensions given in the error and send the request again.

**Symptom: a very large image was accepted, but the model seems to have seen a different size.**
The default value of `oversized_image` is `"downsize"`. Under it, the server shrinks an oversized image to fit, which changes the dimensions the model observes, and it does not tell you. Switch the block to `"error"` if you would rather control the scaling yourself.

**Symptom: a 400 `invalid_request_error` appears after you send earlier thinking back.**
A thinking block has `type: "thinking"`, the `thinking` text and a `signature`. The API uses the signature to verify that Claude generated the block, so the value must be exactly what a previous response returned. A modified block produces this error. Look for code that edits the block, and confirm that the thinking blocks are still in their original order, which is also required.

**Question: the `data` in a `redacted_thinking` block is unreadable. Is it corrupt?**
It is not. That string is opaque and encrypted. Keep it as received and pass it back unchanged:

```json
{"type": "redacted_thinking", "data": "<value exactly as returned by the API>"}
```